**Diagnosing a "permitted customer" error during EFS setup**

"One or more users named in the policy do not belong to a permitted customer" is the kind of message that ends an apply of the Google Cloud setup file for Enterprise Frontier Safeguards (EFS, in beta) customer-owned storage. It means the required accounts weren't allowed, so the file's IAM grants were blocked. The cause is a policy that confines grants to the organization's members and is on by default for organizations created on or after May 3, 2024: domain-restricted sharing.